**Q: What does `inference_data_privacy` cover on a Claude API Workspace update? And can I null out the parts I don't want to touch?**

Omit those parts instead. An omitted member is left unchanged, whereas null isn't accepted for `inference_data_privacy` or for its members.

In Update Workspace (`POST /v1/organizations/workspaces/{workspace_id}`, beta organization API), the parameter has three members:

- `human_review`: whether Anthropic's human review applies.
- `safeguards_storage`: where data retained by Anthropic's safeguards systems goes.
- `transcripts_storage`: where copies of transcripts and cases (Anthropic's safety findings about them) go.

The request needs the `anthropic-beta` value `efs-2026-10-01`, and generally an OAuth token or an API key belonging to a user or service account. This example changes only one member:

```
anthropic-beta: efs-2026-10-01
```

```json
{"inference_data_privacy": {"human_review": {"type": "enabled"}}}
```